Which SKUs (stock keeping units) are about to stock out? What is happening with orders in exception? How did transit break down for last week's shipments? A ShipBob merchant can bring questions like these to Claude, since ShipBob names all three tasks as uses in its Claude marketplace listing. The integration behind them is the ShipBob connector, which ShipBob builds and maintains.